Hoping to simplify things, the developer of a code-review bot trimmed a nested block out of the policy on the AWS key meant to protect the team's Claude data. The key check in Claude then failed. With customer-managed encryption keys (CMEK) on AWS KMS, the organization condition on the encrypt and decrypt statement has to stay, or verification fails.

The fix is to restore this block in `AllowAnthropicCMEKCrypto`, the statement that allows Anthropic's role `kms:Encrypt` and `kms:Decrypt`:

```json
"Condition": {
  "StringEquals": {
    "kms:EncryptionContext:anthropic:org_uuid": ["<ORGANIZATION_UUID>"]
  }
}
```

The placeholder `<ORGANIZATION_UUID>` takes the Anthropic organization ID, written as the UUID without the `org_` prefix. The separate statement that allows `kms:DescribeKey` carries no condition.